Marcus shared just a handful of documents when he set up his study assistant, and he wants to know whether it will still work and what he is losing. The law-student plugin in Anthropic's claude-for-legal repository answers in the LIMITED DATA note, which its cold-start-interview skill adds to a practice profile built from fewer than 10 materials. The note says that downstream skills, the ones that rely on the profile, "will operate but outputs will be thinner." It names three effects. The outline builder doesn't have his format yet. The exam forecast has thin signal on his professors. The IRAC grader, which grades practice essays, won't know his writing patterns. To improve all three, the note recommends gathering more outlines, graded essays or old exams and running `/law-student:cold-start-interview --redo`.